`betas` is an optional list of strings on the `anthropic_beta_bedrock_memory_store` resource of the Anthropic Terraform provider. Its values are sent in the `anthropic-beta` header, on top of `managed-agents-2026-04-01`, which is always sent, and the provider's own `betas`. A change to this list alone updates the resource in place. If the API stops accepting one of the values, correct the list and then run:

```shell
terraform apply -refresh=false
```